A graduate student generates synthetic faces and has already converted each image to the right color format. Two questions remain: what byte length to report, and how to tell whether the meeting software accepted the image.

The virtual camera example in the Zoom plugin for Claude (anthropics/knowledge-work-plugins), for the Zoom Windows Meeting SDK, answers both. Here `frame` is the original OpenCV image, `yuv` is its YUV420 (I420) conversion, and `video_sender_` is the `IZoomSDKVideoSender` stored in `onInitialize`.

```cpp
char* buffer = (char*)yuv.data;
int width = frame.cols;
int height = frame.rows;
int frameLen = yuv.total() * yuv.elemSize();

SDKError err = video_sender_->sendVideoFrame(buffer, width, height, frameLen, 0);
if (err != SDKERR_SUCCESS) {
    std::cerr << "sendVideoFrame failed: " << err << std::endl;
}
```

The length comes from the converted matrix, while width and height come from the original. Any `SDKError` other than `SDKERR_SUCCESS` is printed as a failure.